`usage = message.usage` is the line in Anthropic's Python ticket routing evaluation function that records token consumption. It runs right after the Claude API call and captures the number of input tokens and output tokens that call used:

```python
message = client.messages.create(
    model="claude-haiku-5-5",
    max_tokens=2048,
    output_config={"effort": "low"},
    messages=[{"role": "user", "content": classification_prompt}],
)
usage = message.usage
```

The function returns `usage` to its caller, and cost per classification is calculated from those counts.